**One aggregator class for every Claude stream in C#?**

*I'm writing a shared helper for our codebase. Some callers use `client.Messages` and others use `client.Beta.Messages`. I assumed a single `MessageContentAggregator` covers both, since a stream is a stream. Am I right?*

That assumption needs correcting. The Claude API C# SDK has two aggregators, the helpers that collect stream events as you read them so that the SDK can build the final message. Each one goes with its own client path:

- Streams from `client.Messages` are collected with `MessageContentAggregator`.
- Streams from `client.Beta.Messages` are collected with `BetaMessageContentAggregator`.

Your helper should therefore choose the aggregator according to where the stream came from, using `BetaMessageContentAggregator` for the beta callers.